Auto mode in Claude Desktop is a permission mode in which a safety check reviews Claude's actions and blocks any action it judges risky. When Claude Desktop is deployed on an LLM gateway, that review is performed by default by the model provider behind the gateway. The provider reaches a decision for each action, and the term for that decision is a verdict.